Kofi is a junior programmer with two spreadsheets exported as CSV, one of vendor prices and one of vendor details, and he is unsure how to begin a script that combines them.

The `supplier-selection` skill in Anthropic's StockPilot workshop (repository anthropics/cwc-workshops) shows an example shape for this job:

```python
import csv
sku = "SKU-0057"
catalog = [r for r in csv.DictReader(open("/mnt/user/data/supplier_catalog.csv")) if r["sku"] == sku]
suppliers = {r["supplier_id"]: r for r in csv.DictReader(open("/mnt/user/data/suppliers.csv"))}
# join, normalize, score, sort — print the winner as JSON
```

Both files are read with Python's `csv.DictReader`. `catalog` is a list of the catalog rows filtered to one SKU, the product code. `suppliers` is a dictionary keyed by `supplier_id`, so each catalog row can look up its supplier's details. The example stops there, and the closing comment names the remaining steps: join, normalize, score, sort, and print the winner as JSON.